**Enginy: a prospecting plugin for Claude**

Enginy is a plugin listed in the Claude marketplace at claude.com/marketplace/plugins/enginy. It is aimed at B2B outreach, meaning one business contacting another. According to its listing, Enginy does three main things: it finds B2B prospects by hiring signals, it enriches contacts, and it previews personalized campaigns. A prospect here is a possible buyer, and a campaign is the outreach sent to such buyers.

The plugin contains one connector and six skills. The connector carries the same name as the plugin, Enginy, and it connects to openapi.enginy.ai.

The six skills are:

- ai-message-builder
- ai-research-builder
- ai-snippet-builder
- build-targeted-lead-list
- campaign-angle-finder
- campaign-performance-analyzer

The names fall into three groups. Three begin with "ai-" and end in "-builder", one names the building of a lead list, and two begin with "campaign-".

One of the campaign skills, campaign-angle-finder, shows the scope of a single skill. As the Enginy listing describes it, the skill compares three ways to approach the same buyer. Each way is called a campaign angle, and for every angle the skill gives a distinct opening line, a distinct pain point and a distinct reason to reach out. The buyer stays the same across the three angles, while the opening, the problem raised and the reason for making contact change.